The Vertex AI API is the first thing to enable when preparing Google Cloud for Claude Desktop on 3P with Google Cloud's Agent Platform (formerly Vertex AI). An administrator turns it on for the project in the Google Cloud console. The setup requires a project with Owner or Editor access. It is completed once per Google Cloud project, and that holds whichever authentication approach the organization has chosen.